# How to upload a file from three kinds of input in Java

File uploads in the Anthropic Java SDK pass through `com.anthropic.core.MultipartField`. You build a `MultipartField<InputStream>`, give it to `FileUploadParams.builder().file(...)`, and send the finished parameters with `client.files().upload(params)`. The call returns a `FileMetadata`. Both `FileUploadParams` and `FileMetadata` live in `com.anthropic.models.files`. In the steps below, `client` is an `AnthropicClient`.

**A file on disk.** Open it with `Files.newInputStream` and state its content type.

```java
FileUploadParams params = FileUploadParams.builder()
    .file(
        MultipartField.<InputStream>builder()
            .value(Files.newInputStream(Paths.get("/path/to/file.pdf")))
            .contentType("application/pdf")
            .build()
    )
    .build();

FileMetadata fileMetadata = client.files().upload(params);
```

**An `InputStream`, such as one opened from a URL.** Replace the argument of `file(...)` with a field that wraps the stream and gives it a filename.

```java
MultipartField.<InputStream>builder()
    .value(URI.create("https://example.com/path/to/file").toURL().openStream())
    .filename("document.pdf")
    .contentType("application/pdf")
    .build()
```

**Bytes held in memory.** Put the byte array inside a `ByteArrayInputStream`, then set a filename and a content type.

```java
MultipartField.<InputStream>builder()
    .value(new ByteArrayInputStream("content".getBytes()))
    .filename("document.txt")
    .contentType("text/plain")
    .build()
```

Only the construction of the `MultipartField` differs among the three. The surrounding `FileUploadParams` builder and the `upload` call are written the same way each time. For imports, the disk version needs `java.nio.file.Files` and `java.nio.file.Paths`, the URL version needs `java.net.URI`, and the memory version needs `java.io.ByteArrayInputStream`. All three use `java.io.InputStream`.